**List Models on Google Cloud (Anthropic managed)**

Google Cloud (Anthropic managed) exposes Claude's List Models endpoint on the host `claude.googleapis.com`. The URL path includes the project ID, the location `global` and the workspace ID, and ends in `/invoke/v1/models`. Authentication uses a bearer access token printed by `gcloud auth application-default print-access-token`, sent together with the `anthropic-version` header:

```bash
curl https://claude.googleapis.com/v1/projects/$ANTHROPIC_GOOGLE_CLOUD_PROJECT/locations/global/workspaces/$ANTHROPIC_GOOGLE_CLOUD_WORKSPACE_ID/invoke/v1/models \
    -H 'anthropic-version: 2026-10-21' \
    -H "Authorization: Bearer $(gcloud auth application-default print-access-token)"
```